UV is the recommended tool for installing the dependencies of `cli_project.zip`, the Python starter project for the MCP chatbot in Claude Academy's course "Claude with Google Cloud's Vertex AI". The alternative is pip, which the project also supports. Installing dependencies is the second configuration step, coming after the Anthropic API key is added to the `.env` file, and the project's `README.md` gives detailed setup instructions.